Proving the elements of a claim and disproving or avoiding them call for different civil charts, so a starting posture is taken from the user's practice profile. A profile set to `defense` leads to a map of gaps and affirmative defenses, while one set to `plaintiff` leads to a map of the prima facie case. Either is only a default, to be confirmed against the matter before work begins. The setting is `## Side`, read by the `/claim-chart` skill in Anthropic's claude-for-legal repository.